`examples/support-desk/ANSWER-KEY.md` is a file in the GitHub repository anthropics/single-agent-loop-kit. It belongs to the support-desk example, a small multi-agent system for Tamberwick Home, a made-up company, built from a router plus six subagents. The file lists the planted verdict for each subagent, meaning the verdict that subagent was deliberately built to deserve, together with the evidence planted for it. It opens with an instruction about timing: "Read this after you have run the audit, not before."